**Where self-hosted Claude Code sessions get their configuration directory**

Each session on a self-hosted Claude Code runner (public beta, Team and Enterprise) starts with a `CLAUDE_CONFIG_DIR` seeded from a snapshot that the runner took of `~/.claude` at startup, so edits made later need a restart to take effect. To snapshot a different directory, or an empty one so that nothing is seeded, set the environment-only variable `SELF_HOSTED_RUNNER_HOST_CONFIG_DIR`. Watch one side effect: the location of the `.claude.json` file used for MCP seeding relocates whenever the variable is set, including when you set it to `~/.claude`.